`GET /v1/sessions/{id}/events/stream` is the streaming endpoint of Claude Managed Agents. It sends the events of the session identified by `{id}` in real time, using Server-Sent Events (SSE). The connection is long-lived: it stays open instead of ending after a single batch of events, and the server emits periodic heartbeats to keep it alive.